**Q: What details get pulled from my hiring request first in the job-post-builder skill?**

In Phase 1 of the worked example for job-post-builder, a skill in Anthropic's Small Business plugin, Claude extracts nine fields from the user's message: role title, team or function, key responsibilities, must-haves, nice-to-haves, location, compensation, interview process and offer delivery method.

The example uses a made-up Senior Product Manager hire. There the team is payments, the key responsibility is owning the roadmap for the checkout experience, the must-have is 5+ years of PM experience, and the nice-to-have is a fintech or payments background. Location is remote-friendly with NYC preferred, compensation is USD 160–185k base, the process has three rounds, and the offer goes through DocuSign.